**YAML frontmatter in a Claude Code `SKILL.md`**

`SKILL.md` is the file that defines a Claude Code skill, a set of instructions that Claude adds to its toolkit. The file has two parts. At the top, a block of YAML frontmatter between two `---` markers holds the skill's configuration. After the closing `---`, the skill's instructions follow as ordinary Markdown.

```yaml
---
name: my-skill
description: What this skill does
---

Your skill instructions here...
```